**Q: To lock down where Claude Code telemetry goes, do I need to list the metrics endpoint and the logs endpoint in managed settings too? I assumed a dev could override just one of them.**

No, the generic endpoint is enough on Claude Code v2.1.217 or later. Once `OTEL_EXPORTER_OTLP_ENDPOINT` is in managed settings, Claude Code strips all per-signal endpoints that a developer set, such as `OTEL_EXPORTER_OTLP_METRICS_ENDPOINT` or `OTEL_EXPORTER_OTLP_LOGS_ENDPOINT`. A per-signal endpoint applies to one kind of telemetry only, and with those gone nobody can aim a single signal at another collector.

```json
{
  "env": {
    "OTEL_EXPORTER_OTLP_ENDPOINT": "https://collector.example.com:4317"
  }
}
```

Terminal sessions that export to the Enterprise Admin Console's collector ignore this variable, even in managed settings.